**Noticing when screen-share audio goes on or off**

An app built on the Zoom Video SDK for Web can be told whenever the audio that travels with a shared screen changes state. The notification carries an object with a `state` field whose value is either `'on'` or `'off'`. It is delivered by the `share-audio-change` event, to which a handler is attached with `client.on`. The Zoom plugin in the anthropics/knowledge-work-plugins repository includes it among the events for screen sharing.

```javascript
client.on('share-audio-change', (payload) => {
  const { state } = payload; // 'on' | 'off'
});
```